Activation, the Admin API request that asks Anthropic to check a Google Cloud bucket for Enterprise Frontier Safeguards (beta) customer-owned storage, should wait until 10 minutes after `customer-bucket-setup-gcs.tf` is applied. The grants created by that Terraform file need the time to take effect. The delay also applies in the Claude Console, where you click **Test setup** and wait for **Ready**. In Python:

```python
client = anthropic.Anthropic()

storage = client.beta.organization.external_storage.activate(
    "estrg_01SDCCSbTxrXDpWc1phhtcfK"
)
```